A partly correct AI analysis can reveal an instruction that future prompts need. In one worked example, the AI found the link between attendance and job placement in a quarter's data but overlooked what mattered about a program combining housing assistance with job placement. Telling it to pay special attention to program type fixed the error, so that request became a requirement for later quarters. The example comes from Claude Academy's Claude 101 course and follows Rio, program director at Valley Veterans Services.